A parish administrator named Colette wants help looking people up before committee meetings, and only later might want to save notes or send contact details. Her question is which parts of her new tool just look at records and which need more permission.

The listing for the Bondery plugin for Claude, a personal relationship manager, labels five of its skills on this point. Three are marked "Read only": catch-up, which briefs the user on one person; get-to-know, which researches a person before a meeting; and reach-out, which shows who to contact this week. Two are marked "Needs Full access": remember, which saves a person, conversation or note, and share-person, which emails a contact card. Colette's meeting preparation falls under the read-only skills. Saving notes or mailing cards would call on the two that require Full access.